Finding out which beta name the Claude API rejected takes only a look at the error text, because the bad value is quoted there. The text also suggests two ways forward: check the documentation, or retry with the header removed. After a request sends `invalid-beta-name` in the `anthropic-beta` header, the `400` response holds this line in its `error` object:

```json
"message": "Unexpected value(s) `invalid-beta-name` for the `anthropic-beta` header. Please consult our documentation at platform.claude.com/docs or try again without the header."
```

The field carrying that explanation is `message`.